Sometimes exact wording cannot be located and copied: a heading is visible but its body didn't load, a provision is implied but not written, OCR produced garbage, or the document is truncated. A sub-agent in that position may never set `state: answered` with a composed or reconstructed quote, according to the tabular-review skill in the corporate-legal plugin of Anthropic's claude-for-legal repository. It must leave `value` null, set the state to `needs_review`, and put `quote_unavailable: <reason>` in `notes`.